A newsroom's headline-suggestion service on Cloud Run cannot sign in to the Claude API with its Google identity. The configured service account address looks right, yet when the developer decodes the Google token, that address appears nowhere in it.

He has hit the most common Google Cloud-side cause of a failed Workload Identity Federation (WIF) exchange: a missing `email` claim. WIF trades a Google-signed identity token for a short-lived Claude API access token, and a federation rule for Google Cloud should match both `sub` (the account's numeric unique ID) and `email`. Adding `format=full` to the metadata server request makes the token carry the claim:

```text
GET http://metadata.google.internal/computeMetadata/v1/instance/service-accounts/default/identity?audience=https://api.anthropic.com&format=full
Metadata-Flavor: Google
```

After decoding the new token and confirming that `email` equals the rule's value, he runs the exchange at `POST /v1/oauth/token` again.